An engineer on a language-tutoring app wants the API to summarize early lessons while the newest exchange keeps Claude's reasoning. He has the summarize request drafted but hasn't opted in to anything.

This is compaction with preserved thinking: an API-written summary replaces older messages, and thinking blocks in later turns can remain valid. It is a beta feature and requires the beta header `compact-2026-09-04`. In the Python SDK, the header goes in `betas` on `client.beta.messages.create`. Here `history` holds the messages and `SYSTEM` is the conversation's unchanged system prompt:

```python
summary = client.beta.messages.create(
    model="claude-fable-5-1",
    max_tokens=16000,
    system=SYSTEM,
    betas=["compact-2026-09-04"],
    thinking={"type": "adaptive"},
    messages=history[:2],
    compaction={"type": "summarize"},
)
```

This call summarizes the first two messages on Claude Fable 5.1. Setting `prefix_mismatch_behavior`, which controls what happens to thinking that fails validation, also needs `thinking-binding-controls-2026-08-01`.